Unlocking decades of travel content and helping customers plan memorable trips was the purpose one travel information company had for Claude 2 in August 2023. The company reached Anthropic's model through Amazon Bedrock, a fully managed service for using foundation models by API. Anthropic cited this AI-supported travel planning work as an example when it announced Claude 2 on Bedrock on August 23, 2023, and the company doing it was Lonely Planet.